**Spawning session threads with saved or inline agents**

An agent in Claude Managed Agents can start session threads that run either a saved agent chosen in advance or one that it defines on the spot. The first kind, called predefined, must appear in `predefined_agents`. The second kind, called inline, is defined when the thread is spawned and never gets saved. In the beta Create Agent call (`POST /v1/agents`, `anthropic-beta: managed-agents-2026-04-01`), this ability is the `subagents` member of `multiagent` type `multiagent_20261001`, and setting it to `disabled` removes the ability.

```json
{"subagents": {"type": "enabled", "inline_agents": {"type": "enabled"}}}
```